**Can I put `AZURE_CLIENT_ID` in the scope?**

*Setting up Entra Workload Identity on AKS for the Claude API. The scope wants an app ID and my pod already has `AZURE_CLIENT_ID`. Same thing, right?*

No, these are two different client IDs, and neither can stand in for the other. `<APP_ID>` is the client ID of the app registration that represents the Claude API audience in your Entra tenant. It belongs in the scope `api://<APP_ID>/.default`, which asks Entra for a token addressed to that audience. `AZURE_CLIENT_ID` is injected into the pod by the `azure-workload-identity` webhook. It is the managed identity's client ID and identifies the caller. In a decoded v2.0 token, the first appears as `aud` and the second as `azp`.